**Automatic prompt caching on Claude platforms**

Automatic prompt caching, which uses a top-level `cache_control` field in the request, is generally available on all five Claude platforms: the Claude API, Claude Platform on AWS, Amazon Bedrock, Google Cloud Vertex AI and Microsoft Foundry. One endpoint behaves differently. On Amazon Bedrock's `bedrock-runtime` endpoint, a top-level `cache_control` returns a 400, so requests sent there need explicit cache breakpoints.